# Config review: workspace settings for an agent service on Claude Platform on AWS

A pull request adds settings for a service that uses Claude Managed Agents on Claude Platform on AWS. The workspace was created by calling the `us-west-2` endpoint.

```text
Header:  anthropic-workspace-id: 01AbCdEf23GhIj
IAM ARN: arn:aws:aws-external-anthropic:us-west-2:123456789012:workspace/01AbCdEf23GhIj
```

**Comment 1: the prefix is missing in both lines.** Workspace IDs start with `wrkspc_`. The header on inference and resource requests and the ARN's resource segment use one identical value:

```text
Header:  anthropic-workspace-id: wrkspc_01AbCdEf23GhIj
IAM ARN: arn:aws:aws-external-anthropic:us-west-2:123456789012:workspace/wrkspc_01AbCdEf23GhIj
```

The ARN template is `arn:aws:aws-external-anthropic:{region}:{account-id}:workspace/{workspace-id}`. Workspaces are the primary IAM resource, and policies grant or deny a specific workspace by this ARN.

**Comment 2: drop the plan to reach this workspace from another region's endpoint.** The create call bound it to `us-west-2`, and only that endpoint can access it. Its usage, quotas, cost, files, batches, and Skills roll up under the workspace, which is how the Claude Console produces per-region views.

**Comment 3: IAM also affects the Claude Console.** Operators will manage cloud sandbox configurations on **Environments**, session authentication on **Credential vaults**, persistent agent memory on **Memory stores**, and endpoints on **Webhooks**. Those pages pass through the AWS gateway, so IAM actions govern them. The same holds for **Sessions**, **Files**, **Skills**, **Batches**, and the **Encryption keys** section. Agent definitions are managed on **Agents**, which uses the gateway for everything except its **Observability** tab.